A small bike-repair marketplace runs its quoting agent on self-hosted Claude Managed Agents with Docker Compose. The founder has two directories, one per release, and has finished preparing a rollback. She needs the commands that replace the running version with the earlier one.

In the new Compose directory, she stops the sandboxes first and then the rest of the stack:

```bash
docker compose stop sandbox
docker compose down
```

Then she moves to the old Compose directory, where the stack ran before the upgrade, and starts it:

```bash
docker compose up --build -d
```

This command waits until the server is ready. If it fails, she runs `docker compose logs`. A log containing `cannot downgrade` means she stops the redeploy and restores a database backup.